A sell-side banker has a long confidential information memorandum (CIM) and a pile of filings. She wonders what groundwork happens before any of it becomes a committee-ready spreadsheet.

The datapack-builder skill, in the Investment Banking plugin of Anthropic's financial-services GitHub repository, lays out a step-by-step workflow for Claude. Phase 1 is called Document Processing and Data Extraction, and it has five steps:

1. Step 1.1: Analyze source data
2. Step 1.2: Extract financial statements
3. Step 1.3: Extract operating metrics
4. Step 1.4: Extract market and industry data
5. Step 1.5: Note key context

The material gathered here feeds the later phases: Phase 2 normalizes and standardizes the data, and Phase 3 builds the Excel workbook. For the banker's documents, Phase 1 means reviewing their structure, pulling out financial, operational and market data, and recording context such as the transaction rationale.